**Q: Are the dollar amounts on Anthropic's 370-task agentic-coding benchmark just total tokens times the plain input price? That would overstate what I'd pay with prompt caching on.**

No, caching is built into the figures. Anthropic's internal agentic-coding benchmark reports cost per attempt, at list prices, following how a customer's organization is metered on the Claude Platform. For every request in the agent loop, the prompt carried over from earlier turns counts as a cache read, and the tokens new to that request count as a 5-minute cache write. Those counts come from the usage records of the runs. Advisor calls, in which the working model consults a second model, are handled separately: they use no cache, so each is priced from the tokens recorded for it.